For a language learning app, the lesson screens live in one GitHub project and the scoring logic in another. The developer runs the agent twice, once per project, and copies notes from the first run into the second.

A single Claude Managed Agents session can mount both. Each repository gets its own `github_repository` hash in the `resources` array, which lists what is mounted into the session, and each hash has its own mount path:

```ruby
resources = [
  {
    type: "github_repository",
    url: "https://github.com/org/frontend",
    mount_path: "/workspace/frontend",
    authorization_token: "ghp_your_github_token"
  },
  {
    type: "github_repository",
    url: "https://github.com/org/backend",
    mount_path: "/workspace/backend",
    authorization_token: "ghp_your_github_token"
  }
]
```

The array is passed as `resources:` to `client.beta.sessions.create` in the Ruby SDK. Both entries state an `authorization_token`. Here the value is the same in the two hashes, yet it is still written once per repository.